`cloudflared` is the second container of the tunnel stack in the MCP tunnels quickstart for Claude Platform (research preview), next to the `mcp-proxy` service. It runs a digest-pinned `cloudflare/cloudflared` image and points at `http://localhost:8080`. The tunnel's token arrives as `TUNNEL_TOKEN`, listed without a value so that it passes through from the shell.

```yaml
cloudflared:
  image: cloudflare/cloudflared@sha256:0e56c13c7058fcef9c4f0e7d83372f82330548dbf8f8b366f3d8b506526d93b2
  command: tunnel --no-autoupdate run --url http://localhost:8080
  environment:
    - TUNNEL_TOKEN
  network_mode: "service:mcp-proxy"
  restart: unless-stopped
```